**Q: We run our plant on a few systems that the Claude for Manufacturing plugin doesn't connect to directly. Does setup do anything about those?**

It does, in Step 12 of the plugin's `onboarding` skill, called Connector options. The step runs once, after the gaps list (the list of things still missing from setup). It covers every system the plant named in Step 1 that is not one of the four supported connectors: Microsoft 365, Oracle NetSuite, Infor M3 and Autodesk Fusion.

The step only reports. It tells you what exists for each of those other systems so that the plant can choose a route, and it never connects anything itself. The plugin is a reference implementation that is not actively maintained.